Searching a concert-ticketing company's repositories for `initial_events` turns up only one Python script, although the engineer knows that the PHP storefront and the Go backend also start agents with an opening message. The search missed them because the Claude Managed Agents (beta) SDKs spell the field differently. It is the optional array of events sent when a session is created, and its name by language is:

| SDK | Field |
| --- | --- |
| Python | `initial_events` |
| Java, PHP | `initialEvents` |
| C#, Go | `InitialEvents` |

The C# and Go SDKs capitalize the `agent` field too, writing it as `Agent`. To find every call site, she searches the storefront for `initialEvents` and the backend for `InitialEvents`. All three spellings name one field, which accepts up to 50 events of type `user.message` or `user.define_outcome`.